**Two spawn options for threads, with inline agents off**

Say a lead agent in Claude Managed Agents (beta) should hand a sub-task either to one named worker or to a copy of itself, each running in its own thread, while inline agents stay turned off. A copy keeps the lead's model, system prompt and tools but cannot delegate further. The worker, created earlier so that `worker.id` is available, runs on its own configuration. This Python dictionary expresses the choice:

```python
{"type": "enabled",
 "predefined_agents": [worker.id, {"type": "self"}],
 "inline_agents": {"type": "disabled"}}
```

It is the value of `"subagents"` in the lead's `multiagent` argument, whose `"type"` is `"multiagent_20261001"`.